**`networking.type` on a Managed Agents environment**

`networking.type` is the environment setting in Claude Managed Agents (beta) that governs the agent's network reach from a cloud environment. Its recommended value is `limited`, paired with only the hosts the agent needs, which go in `allowed_hosts` (Java and PHP: `allowedHosts`; C# and Go: `AllowedHosts`). Set `networking` in every environment create request, because a request that omits it might get `unrestricted`.